**The five OAuth client flags in the MCP Inspector**

`--client-config`, `--client-id`, `--client-secret`, `--client-metadata-url` and `--callback-url` are the MCP Inspector's OAuth client flags. The `mcp-inspector` launcher forwards arguments to one of three clients (web, CLI or TUI), and only the CLI and TUI define these five. The web client does not accept them on the command line and gets the equivalent settings from its Client Settings dialog.